Wealthbox is a CRM that connects Claude to client records and meeting history as part of Claude for Financial Advisors. A quote in Anthropic's announcement of the product said advisors have spent years building deep client context in Wealthbox and can now bring it straight into Claude. The tasks it named were preparing for meetings, handling follow-up and drafting communications, with everything staying connected to the CRM the practice runs on.